Freelance developer Ingrid sees notifications from the Claude API falling into her "unknown" bucket. Her list of expected names contains `session.idled`, yet the logged name is `session.status_idled`, and she suspects that she made a typo.

Both names are valid. The Claude API's beta webhooks define four session status event types: `session.status_rescheduled`, `session.status_run_started`, `session.status_idled` and `session.status_terminated`. Each carries `session_id`, the ID of the session that triggered the event. `session.status_idled` is a separate event type from `session.idled`, so an exact match on one never catches the other. Ingrid lists the status types explicitly in her plain Python handler and keeps `session.idled` as its own case:

```python
STATUS_EVENTS = {
    "session.status_rescheduled", "session.status_run_started",
    "session.status_idled", "session.status_terminated",
}
data = payload["data"]
if data["type"] in STATUS_EVENTS:
    print("status", data["session_id"])
elif data["type"] == "session.idled":
    print("idled", data["session_id"])
```